So that no callbacks are missed, a Windows application built on the Zoom Video SDK puts its callback object in place ahead of the join request. The session join example in the partner-built Zoom plugin opens its `JoinSession()` function with that step, before it builds the session context or calls `joinSession`:

```cpp
// Register delegate BEFORE joining
g_sdk->addListener(new MyDelegate());
```

`MyDelegate` is declared as `class MyDelegate : public IZoomVideoSDKDelegate`, `g_sdk` is the SDK pointer, and the method that attaches the delegate to it is `addListener`.